"Features of Claude" is a section of the Claude Academy course "Claude with Google Cloud's Vertex AI", positioned between Retrieval Augmented Generation and Model Context Protocol. It has lessons on extended thinking, image support and citations. Prompt caching takes up the rest, with lessons titled Prompt caching, Rules of prompt caching and Prompt caching in action. A quiz on features of Claude ends the section.